The List Plugins endpoint of the Claude API, `GET /v1/organizations/plugins`, accepts two kinds of credential. The first is an Admin API key that carries either the `read:plugins` scope or the `read:org_audit` scope. The second is a Compliance Access Key with the `read:compliance_org_data` scope, which is accepted only while the Compliance API is enabled. The endpoint is offered to Claude Enterprise organizations only, and not to those with HIPAA readiness enabled or to Claude Platform (Claude Console) organizations.